A graduate student named Tunde maintains the analysis code for his lab. Over the semesters, labmates have created dozens of branches, and he cannot tell which ones have drifted from the main line or which were merged long ago and are only clutter.

The Branchline plugin for Claude, listed in the Claude marketplace, shows three things that match his questions. First, it draws a branch graph that includes tags and HEAD, the Git pointer to what is currently checked out. Second, it shows how each branch stands against main. Third, it indicates which merged branches can go. Tunde can use the graph to orient himself, the comparison with main to understand each labmate's branch, and the merged-branch indication to decide what to clean up. Branchline presents all of this live beside the chat.